Among enterprises, 87% planned to take on more complex AI agent projects in 2026 instead of staying with simple task automation, the highest share of any company segment surveyed. Across all organizations the figure was 81%, or roughly eight in ten. These numbers describe stated plans rather than completed deployments, and they were published in the 2026 State of AI Agents Report on claude.com.